While automating offboarding for a closed support queue, Amara copied the Slack channel's identifier and dropped it into the last part of the URL for removing a Claude Tag Bundle from that channel. A reviewer flagged the pull request.

The reviewer was right. In Detach Bundle, the beta Claude API organization endpoint `DELETE /v1/organizations/claude_tag/bundles/{bundle_id}/targets/{target_id}`, the `target_id` path parameter is the identifier of the Bundle Target, which is the attachment of a Bundle to a Slack channel or Slack workspace. It is a string that starts with `btgt_`, and it is never the identifier of the channel or workspace.

Amara should look up the Bundle Target's own identifier, which Attach Bundle and List Bundle Targets return, and place that value in the path. A check that the value begins with `btgt_` would catch this mix-up in her code.